**Executor reference: `claude-haiku-4-5`, `claude-sonnet-4-6`**

Both `claude-haiku-4-5` and `claude-sonnet-4-6`, when set as the request's top-level `model` (the executor), work with seventeen advisors in the Claude API's beta advisor tool. The advisor is the `model` inside the tool definition and can be `claude-mythos-5-2`, `claude-fable-5-2`, `claude-mythos-5-1`, `claude-fable-5-1`, `claude-mythos-5`, `claude-fable-5`, `claude-opus-5-6`, `claude-sonnet-5-6`, `claude-opus-5-5`, `claude-opus-5`, `claude-opus-4-8`, `claude-opus-4-7`, `claude-opus-4-6`, `claude-sonnet-5-5`, `claude-sonnet-5`, `claude-haiku-5-5` or `claude-sonnet-4-6`. No other executor has a wider choice. An advisor outside this list returns `400 invalid_request_error`.